**Q: Our old Claude Code Action workflows pass the task text in two ways, some with `direct_prompt` and some with `override_prompt`. Where does each one go in v1.0?**

Both go to the `prompt` input, since v1.0 deprecates the two v0.x inputs. For `direct_prompt`, `prompt` is a direct drop-in replacement. For `override_prompt`, you also switch to `prompt`, and you use GitHub context variables instead. A v0.x template like this:

```yaml
override_prompt: |
  Analyze PR #$PR_NUMBER in $REPOSITORY
  Changed files: $CHANGED_FILES
  Focus on security vulnerabilities
```

becomes a `prompt` that draws on GitHub's context:

```yaml
prompt: |
  REPO: ${{ github.repository }}
  PR NUMBER: ${{ github.event.pull_request.number }}

  Analyze this pull request focusing on security vulnerabilities in the changed files.

  Note: The PR branch is already checked out in the current working directory.
```